**Surely passing `--bedrock-region` to `ant` forces the call to Amazon Bedrock, even with my `ANTHROPIC_API_KEY` still exported?**

It doesn't. The latest version of the `ant` CLI targets Bedrock's `bedrock-runtime` endpoint when you pass `--bedrock-region` or set `ANTHROPIC_BEDROCK_REGION`, but several settings outrank the region and can send the request somewhere else. Leave these unset:

- `ANTHROPIC_API_KEY` and `ANTHROPIC_AUTH_TOKEN`
- an `ant` profile chosen with `--profile` or `ANTHROPIC_PROFILE`
- Workload Identity Federation variables
- settings for other cloud platforms

With those cleared, this command reaches Claude Opus 5.6 on Bedrock:

```bash
ANTHROPIC_BEDROCK_REGION=us-west-2 ant messages create \
  --model global.anthropic.claude-opus-5-6 \
  --max-tokens 1024 \
  --message '{role: user, content: "Hello, world"}'
```

Because Claude Opus 5.6 is a Covered Model, confirm that you meet its data retention requirement before sending it.